Collapsing a React project into one HTML file relies on four packages: parcel, @parcel/config-default, parcel-resolver-tspaths and html-inline. Once they are installed, a `.parcelrc` config that supports path aliases is written, Parcel builds the app with no source maps, and html-inline folds every asset into the HTML. A single script handles the whole sequence, `bundle-artifact.sh`, in the web-artifacts-builder skill of Anthropic's anthropics/skills repository.

```bash
bash scripts/bundle-artifact.sh
```